**Two ways TELUS uses Claude: a comparison**

Anthropic's customer story about TELUS, a communications technology company based in Canada, divides the company's Claude implementation into two dimensions. One serves software developers, and the other serves team members in every department.

| | Developer dimension | Company-wide dimension |
|---|---|---|
| Who | Developers | Team members across every department |
| Access route | Tools like GitHub Copilot, Cline and Claude Code | Fuel iX, TELUS's proprietary generative AI platform |
| Purpose | Software development | Custom AI solutions for specific needs |
| Reported result | Engineering teams shipping code 30% faster | More than 13,000 custom AI solutions created |

On the developer side, the story attributes Claude's appeal to seamless integration into existing workflows and strong instruction-following. Developers could work with Claude inside tools they preferred, such as GitHub Copilot, Cline and VS Code. Justin Watts, Distinguished Engineer at TELUS, said: "Developers don't want to abandon the tools they already love and switch to something completely new."

On the company-wide side, team members built solutions for accessing HR policies, real-time translation, brand guidelines and conversation coaching. The story presents this as TELUS's "everyone should be a builder" philosophy made real by Claude. Ideas that once needed months of help from development teams could be pursued in real time, and senior leaders decades removed from writing code were producing Slack applications for daily operations.

For the company overall, the story counted 57,000 TELUS team members actively using generative AI.